Part of a Terraform configuration may need a different Claude API identity from the rest, for example a profile in another organization. With the Anthropic provider, keep the unaliased block for the first identity and add one block for each further identity, with settings such as `alias = "research"`, `organization_id = var.research_organization_id` and `profile = "research"`. Selection differs by kind: a single resource writes `provider = anthropic.research`, whereas a module uses the plural form, `providers = { anthropic = anthropic.research }`.